A code reviewer who sees a loop calling `.text` on each element of a Claude reply, with no condition, should flag it. In the Anthropic Python SDK, the elements are not all text: thinking blocks (`ThinkingBlock`), tool-use blocks (`ToolUseBlock`) and further kinds can share the list with `TextBlock` objects. The fix is a filter on the block's `type` attribute while iterating over `response.content`.

```python
response = client.messages.create(
    model="claude-opus-5-6",
    max_tokens=16000,
    messages=[{"role": "user", "content": "What is the capital of France?"}],
)
for block in response.content:
    if block.type == "text":
        print(block.text)
```